Tomás is building an internal admin screen that shows his company's Message Batches with "next" and "previous" buttons. He planned to send a page number to the Claude API and finds no parameter for one.

The List Message Batches endpoint (`GET /v1/messages/batches`, beta API reference) paginates with cursors. A cursor is the ID of an object that marks a position in the list. There are two optional cursor query parameters. `after_id` returns the page of results immediately after the given object, and `before_id` returns the page immediately before it.

His "next" button would send:

```bash
curl "https://api.anthropic.com/v1/messages/batches?after_id=msgbatch_013Zva2CMHLNnXjNJJKqJ2EF" \
    -H 'anthropic-version: 2026-10-21' \
    -H "Authorization: Bearer $ANTHROPIC_API_KEY"
```

The "previous" button would send `before_id` with an ID instead. Both parameters are optional strings, so the first screen needs neither.